**Q: What's the `zoom-rtms` skill for in the Zoom plugin for Claude?**

It is the reference skill for Zoom Realtime Media Streams (RTMS), Zoom's way of giving an app live media. The file sits in the GitHub repository anthropics/knowledge-work-plugins, at `partner-built/zoom-plugin/skills/rtms/SKILL.md`, inside the partner-built Zoom plugin for planning, building, and debugging Zoom integrations. Its description says to use it after routing to a live-media workflow, when the work involves processing real-time audio, video, chat, transcripts, screen share, or contact-center voice streams. In other words, the skill supplies background on live Zoom media pipelines once the conversation has already been directed toward that kind of project.